Context compaction in Claude Code offers two moments at which a hook, a user-defined handler that runs automatically, can act. Work that should happen once compaction has finished belongs on the `PostCompact` event. Work that must happen ahead of compaction, while it has not yet taken place, belongs on the event named `PreCompact`.